**Claude stopped halfway through an answer and my UI still shows the first paragraph. What happened?**

I stream responses from the Claude API into a chat window. Once in a while the text just ends partway. Is the connection dropping?

**Answer:** Check whether it was a streaming refusal. On Claude Platform, safety classifiers check a response while it streams, and they can stop it for a possible policy violation. The stream then ends as a refusal, which the Messages API reports as `stop_reason` `"refusal"`. Because the check runs during streaming, the stop sometimes comes after your app has already displayed part of the text. Your stream handler has two jobs in that case: detect the refusal, and discard the partial text that it showed.